**Why is every file upload from my Claude browser agent refused?**

*New to this. Claude needs to attach a file to a web form, and I thought uploads just worked.*

Uploads are opt-in with the browser toolset in the Anthropic Python and TypeScript SDKs (beta). The `file_upload` member starts out disabled. Also, when you haven't passed a file policy (`file_policy` in Python, `filePolicy` in TypeScript), the SDK rejects any upload that names a path or a document ID.

To turn uploads on, supply a `BetaLocalFilePolicy` in Python or a `BetaNodeFilePolicy` in TypeScript. Give it a single upload directory containing the task's files and nothing more. You also enable `file_upload` in `configs`, implement it in your driver, and pass a `confirm` callable, which approves or refuses each call.